A QA lead has been asked to choose between several tools that fill in forms on other companies' websites, and vendor demos aren't enough to convince her. Freedom Forever, the residential solar installer, faced the same choice of agent framework and built a formal benchmark around its hardest problem: automating permit submissions on third-party websites. Its team created eight internal mock sites that replicated real-world challenges, namely simple single-page forms, multi-step workflows, blocking interfaces such as cookie consent and pop-ups, iframes, and shadow DOM elements. They ran five iterations per site, compared what each framework submitted against the expected results, and kept video recordings to verify accuracy. Freedom Forever chose Claude Agent SDK after this testing. The QA lead can borrow the structure: mock sites for each obstacle, repeated runs, expected outputs and recordings.